**A closed laptop lid and a stuck trivia pack**

While testing a pub-quiz generator on Claude Managed Agents (beta), a developer runs the self-hosted TypeScript polling process on a laptop. The lid closes just after a work item is claimed and before it is acknowledged, and that quiz pack never gets written.

The work poller can recover such items. It is the SDK helper that polls the work queue and hands over each claimed session: `new WorkPoller()` in TypeScript, `work.poller()` in Python, `environments.NewWorkPoller()` in Go. Its `reclaimOlderThanMs` option (Python: `reclaim_older_than_ms`; Go: `ReclaimOlderThanMs`) reclaims work items that were claimed but never acknowledged within the given window.

The value is in milliseconds. For a one-minute window the developer sets `60000`, whereas `60` would mean 60 milliseconds. The option is defined for items that were never acknowledged.